Priya runs marketing for a small software company and is drafting copy for a product launch. Her team has already interviewed buyers and built personas, but the drafts she writes with Claude keep drifting toward her own guesses about what customers care about. She wants the work tied to what those buyers actually said.

GetWhys, a plugin listed in the Claude marketplace on claude.com, addresses this need. According to its listing, the plugin grounds marketing, sales, and go-to-market work in what real buyers said. It does so using the user's own GetWhys material: interviews, personas, and messaging frameworks. That fits Priya's case, because her team keeps its buyer research in GetWhys. To get the plugin, she opens the listing at https://claude.com/marketplace/plugins/getwhys and selects "Add to Claude," which opens in a new tab.